Anthropic's Rust SDK covers message threads (beta) on the Claude Messages API only at the request level. It exposes the `thread` parameter, which marks a request as creating or continuing a server-held conversation. It ships no thread helper, the object that in SDKs such as Python and TypeScript creates the thread, tracks the conversation and replays it after `thread_not_found`.